**The Apps tab in the MCP Inspector web client**

The Apps tab is where the MCP Inspector's graphical web client runs MCP Apps, which are tools that carry their own UI. It appears when the connected server exposes MCP App tools. The tab renders the chosen app in a sandboxed iframe served from a port separate from the Inspector's own, and it exercises the `ui/*` bridge. Panels below the frame display two streams from the view: its `ui/message` submissions and its `notifications/message` logs.